A cloud administrator reading logs saw that a credential script had run for an employee who swore she had only typed a few words into a new task and then closed it. He suspected a bug in the script.

The script was working as written. Claude Desktop v19.56994.1 (2026-12-22) changed tasks in third-party (3P) deployments so that Claude Code can start while a person types, as it does in the Code tab. Typing alone can therefore trigger three things even if nothing is sent: plugin hooks, an AWS profile's `credential_process`, and the `otlpHeadersHelper` script.

He should not read a run of any of these as proof that a message was submitted. It is also a reason to review what each hook and script does, given that it can run for a draft that someone abandons.